**Security briefing: how Claude Code on the web contains its tasks**

Claude Code on the web (now called cloud sessions) runs delegated coding tasks on Anthropic-managed cloud infrastructure. A user can assign many tasks there, and Anthropic suggests the feature for bug backlogs, routine fixes and parallel development. Anthropic's October 20, 2025 announcement described three security-related elements under the heading "Security-first cloud execution."

**The sandbox.** Every task runs in an isolated sandbox environment, meaning a contained space set apart from other work. Two kinds of restriction apply to it: limits on the network and limits on the filesystem.

**The Git proxy.** A proxy is an intermediary service through which requests pass. Git interactions in Claude Code on the web are handled by a secure proxy service. According to Anthropic, this service ensures that Claude can only access authorized repositories, and it helps keep code and credentials protected throughout the entire workflow.

**Custom network configuration.** The user has a say in what the sandbox can reach. By adding a custom network configuration, the user selects which domains Claude Code may connect to. A team whose tests depend on npm packages, for example, can allow Claude to download those packages over the internet so that it can run the tests and validate its changes.

The three elements cover different things. The sandbox restricts network and filesystem access for each task, the proxy governs which repositories Git operations can touch, and the network configuration is the setting a user adds to choose permitted domains.